# How to repair the mcp-proxy configuration

mcp-proxy is the Anthropic proxy container in the Docker Compose MCP tunnel set up by `/create-docker-mcp-tunnel` (mcp-tunnels plugin). It terminates the tunnel's inner TLS handshake and routes requests by hostname to a private MCP server. A working `config/mcp-proxy.yaml`, mounted into the container as `config.yaml`, looks like this:

```yaml
listen_addr: ":8080"
log_level: info
tunnel_domain: <TUNNEL_DOMAIN>
tls:
  cert_file: /data/tls.crt
  key_file: /data/tls.key
routes:
  echo: http://hello-mcp:9000
```

1. **Check the shape of `routes`.** An exit with `cannot unmarshal !!seq into map[string]string` means the setting was written as a YAML list. Rewrite it as a map of the form `routes: { name: http://host:port }` instead of a list of objects.
2. **Check the key's permissions.** The proxy runs as a non-root user, so a key file with mode `0600` makes it exit with `open /data/tls.key: permission denied`. The command's fix is `chmod 644 data/tls.key`.
3. **Check `tunnel_domain`.** If it is absent or incorrect, the proxy logs `no route for host` and callers receive `502 No route configured for host`. Copy the domain exactly as the tunnel detail page in the Claude Console shows it.
4. **Restart the proxy after any edit.**

```bash
docker compose restart mcp-proxy
```

The last step is always needed for config changes. The proxy does not hot-reload `config.yaml`; the only thing it reloads is `tls.cert_file`. Running `docker compose up -d` alone is not enough, because it won't recreate the container when only a file's contents have changed. A corrected `tunnel_domain` therefore has no effect until the restart.